**Q: No usable backup, `data/` deleted. Claude Enterprise MCP tunnel, Docker Compose. What's the order of operations?**

A: Work from the deployment directory and rebuild in five steps.

1. Create the directory:

```bash
sudo install -d -m 0700 -o 65532 -g 65532 data
```

2. Store your connect token again, but don't start the stack.
3. Put the certificates back, using the case that fits the host and your certificate option.
4. After setup passes or after the certificate copy, create both containers again. Skip this if the procedure for switching to a certificate authority (CA) that setup added already did it.
5. If the connect token is new, have an Owner (Owner or Primary Owner) revoke the old one.

Research preview tunnels need release 3.0.0 or later for these steps.